**General agent limitations in browser use**

The browser use tool (`browser_toolset_20260801`) lets Claude work with webpages through page structure as well as screenshots, but it still carries the general agent limitations of the computer use tool, Claude's tool for controlling a full desktop. Three carry over: latency, vision accuracy and the risk of prompt injection. Everything that a live page supplies is untrusted input, and actions taken on it can have real effects.